**Briefing: external data sources of the Prior Authorization Review Skill**

The Prior Authorization Review Skill, part of Anthropic's Claude for Healthcare plugin, consults four outside sources during Subskill 1, Intake & Assessment, the phase that evaluates a prior authorization request. Three are reached through MCP (Model Context Protocol) connectors, and one is reached by fetching from the web.

| Task | Route |
|---|---|
| Validate provider credentials | NPI MCP Connector |
| Validate ICD-10 codes (batch validation) | ICD-10 MCP Connector |
| Validate CPT/HCPCS codes | WebFetch to the CMS Fee Schedule |
| Search coverage policies | CMS Coverage MCP Connector |

**Limit on coverage policies.** The policies that arrive through the CMS Coverage MCP Connector are Medicare LCDs/NCDs, meaning local and national coverage determinations. The skill's disclaimers warn that when a review concerns a commercial or Medicare Advantage plan, payer-specific policies may differ and have not been applied.

**Behavior in demo mode.** Sample case files for demonstration are stored in `assets/sample/`, and using them switches the skill to demo mode. One lookup is dropped in that mode: the NPI MCP lookup is skipped, and only for the sample provider. All other MCP calls, namely ICD-10 and CMS Coverage, run as they normally do. The demonstration covers the complete workflow and uses a pre-configured lung biopsy case.